A platform engineer at an electronics retailer routes all AWS traffic through an internal gateway that signs requests on the way out. He is setting up the Agent SDK runtimes from Anthropic's commerce-agents repository on Bedrock's Mantle endpoint and needs to know how to tell them that the gateway does the signing.

The required switch is `CLAUDE_CODE_USE_MANTLE=1`, read by the Claude Code CLI that the SDK starts. Credentials come from the AWS standard chain, and model ids take the `anthropic.` form, unlike the inference-profile ids of the Invoke API. Two variables are optional: `ANTHROPIC_BEDROCK_MANTLE_BASE_URL`, and `CLAUDE_CODE_SKIP_MANTLE_AUTH`, which is set to `1` when a gateway signs the requests. His setup fits that condition.

```python
options, toolset = make_options()
options.env.update({
    "CLAUDE_CODE_USE_MANTLE": "1",
    "CLAUDE_CODE_SKIP_MANTLE_AUTH": "1",
})
options.model = "anthropic.your-served-model"
```